**What is "tags: every key must name a tag key defined in claude.ai's settings" telling me? First day with this API.**

That message comes from the Claude Admin API for project tags (beta). It arrives as a `400` error of type `invalid_request_error`, with `unknown_tag_key` in `error.details.error_code`. It means that one of the names in your request's `tags` field isn't among your organization's tag keys.

To fix it, list your organization's tag keys and compare each name that you sent with the `key` values in the result. The match has to be exact. The error doesn't say which name caused it, so check all of them. You can also send the tags one at a time, but each request that the API accepts takes effect on the project.